**Q: A coworker in another of our company's Claude Enterprise organizations invited me to an artifact, but I get "This invitation isn't available." What's wrong?**

You're likely signed in to the wrong place. For these cross-organization invitations (in beta on Enterprise plans), you must be signed in with the address that was invited, and to an organization under the same parent organization as your coworker's. If you belong to several organizations or also keep a personal account, switch to the right one before opening the invitation. Otherwise you'll see that message or "Page not found."

There's a second requirement for some actions. Commenting, editing, or opening a doc or sheet needs Artifacts turned on in your own organization.